**The overhead of Claude Code subagents**

Claude Code subagents, isolated Claude instances that take a task and return only the result, carry overhead. Each one spins up its own context, consumes tokens, and adds a layer of indirection between the developer and the work. Anthropic says they are worth that cost when context isolation, parallelism, or a fresh perspective actually helps, which makes those three benefits the test for delegating.